**Do I have to lock down both input and output for a Claude offering to be non-promptable?**

One side is sufficient. Ask whether your customers can tell Claude what to do in their own words, and whether they can get back whatever they ask for.

- **Yes to both:** promptable.
- **No to either or both:** non-promptable.

The condition people overlook is enforcement: a "no" counts only if your product enforces it. Writing "only discuss our catalog" in a system prompt doesn't qualify by itself. The product needs guardrails that make the offering non-promptable. The outcome matters when you offer customers Enterprise Frontier Safeguards (EFS) or, on certain models, zero data retention (ZDR), because it sets whom you can serve.